**The ext-auth extensions and enterprise identity providers**

The MCP ext-auth extensions address a problem that enterprise environments have with per-user authorization in the Model Context Protocol (MCP). Enterprises often run a centralized identity provider (IdP) that enforces policy across all applications. Asking employees to authorize each MCP server individually has two costs in that setting: it creates friction, and it bypasses the security controls already in place.